During an architecture review at a publishing company, the team lead asks why their Model Context Protocol (MCP) server can't keep prompting users out of the blue under a warning label, as often happens with older features.

SEP-2260, the MCP proposal created 2026-02-16 and now Final, answers this directly. It looked at soft deprecation, meaning **SHOULD NOT** language that discourages standalone server-initiated `roots/list`, `sampling/createMessage` and `elicitation/create` requests, and turned it down for two reasons. First, MCP never intentionally supported that behavior. Second, leaving it ambiguous prevents transports from being simplified.

The team's server asks for information right after initialization through elicitation, the mechanism by which a server gathers input from the user. SEP-2260 encourages deferring such requests until a client request actually needs the information, then sending them inside it. Later protocol changes appear in the current MCP specification rather than in the SEP.